Not every model can serve as the fallback for a given Claude API request. In the server-side fallback beta, three choices are rejected: a model you have no access to, the same model that the request already targets, and any model missing from that model's permitted list. The list is `allowed_fallback_models` on GET /v1/models/{model}, so pick from it when filling in `fallbacks`. A bad choice returns a 400 error that begins "'{entry}' is not a valid fallback target for '{model}'".